Kiosks in a shopping mall answer "where is this shop?" questions with Claude. The TypeScript kiosk code has never held a key, because the mall's proxy adds the credential on the way out. The client signalled this with `"X-Api-Key": null` in its default headers, and that line no longer does the job after upgrading `@anthropic-ai/sdk` to 1.0.0.

Version 0 of the Anthropic TypeScript SDK offered two ways for a client to declare that it has no credential: `"X-Api-Key": null` or `Authorization: null` in `defaultHeaders`. Version 1, which uses API version `2026-10-21` and sends keys as `Authorization: Bearer <key>`, accepts only the second:

```typescript
// Before (v0)
const client = new Anthropic({ defaultHeaders: { "X-Api-Key": null } });

// After (v1)
const client = new Anthropic({ defaultHeaders: { Authorization: null } });
```

The Claude API still accepts a key in either header, so it takes whichever of the two the proxy adds.